**Who may do what: agent, client and server in a workflow run**

A workflow in Claude Managed Agents is a program that an agent writes to run many agents, and a workflow run is its execution. The feature, dynamic workflows, is in beta (header `managed-agents-2026-04-01`) on the Claude API, Claude Platform on AWS and Claude Models on Google Cloud (Anthropic managed). Responsibility is divided as follows.

| Party | Role | Boundary |
| --- | --- | --- |
| Agent on the primary thread | It writes workflows and starts runs. | No other agent in the session starts runs. |
| Agent in a run's thread | It does part of the work. | It can't start a run, so runs never nest. |
| Your client | It can ask the agent to stop a run, and archiving the session can end one. | No event it sends ends a run. It can't stop a run's thread by ID, or archive one while the run is open. |
| Server | It executes the workflow and enforces limits and rules. | Some limits and rules are unlisted. |

The client's view is narrower than the agent's. The workflow's code isn't shown, although you can ask the agent for the workflow. The agent's tool calls that start and manage runs are hidden, as is the result that each thread hands back to the workflow.

For the unlisted limits and rules, the client's signal is a `workflow_run.error`, and what follows depends on timing. A workflow that exceeds such a limit when the agent starts it is refused, and no run exists. A run that crosses one later can end with `unknown_error`. When the server discovers after the start that the workflow breaks a rule other than a limit, the run can end with `program_error`.